Cheng administers a media company's Google Cloud project, where the teams use Claude through the Anthropic-managed offering. A manager asks which telemetry exports are configured, and Cheng wants to answer using the gcloud login already on his laptop.

On Google Cloud (Anthropic managed), the beta List Telemetry Destinations endpoint is called through `claude.googleapis.com` with a gcloud access token:

```bash
curl https://claude.googleapis.com/v1/projects/$ANTHROPIC_GOOGLE_CLOUD_PROJECT/locations/global/claudeOrganization/invoke/v1/organizations/telemetry_destinations \
    -H 'anthropic-version: 2026-10-21' \
    -H "Authorization: Bearer $(gcloud auth application-default print-access-token)"
```

Cheng sets `ANTHROPIC_GOOGLE_CLOUD_PROJECT` to his project. The URL uses the `global` location, and the usual path, `/v1/organizations/telemetry_destinations`, follows `claudeOrganization/invoke`. The bearer token is printed inline by `gcloud auth application-default print-access-token`. The response lists the organization's destinations, newest first.